"How do I describe each item in the array?" asks a developer at a board game publisher. She has dozens of rulebook chapters to simplify for younger players and wants to send them to Claude together from PHP.

She is using the Message Batches API, which accepts many message requests in one call. In the Claude PHP SDK, every entry given to `$client->messages->batches->create(requests: [...])` is an array with two keys. `customID` is her own label for the request, and `params` holds the message parameters, written in camelCase, such as `maxTokens`:

```php
$requests = [];
foreach ($chapters as $slug => $messages) {
    $requests[] = [
        'customID' => $slug,
        'params' => [
            'model' => 'claude-opus-5-6',
            'maxTokens' => 1024,
            'messages' => $messages,
        ],
    ];
}
$batch = $client->messages->batches->create(requests: $requests);
```

The model, token limit and messages sit inside `params`, next to the label. The label key may also be written `custom_id`, but `customId` goes out as written and leaves the request without a `custom_id`.